A tech lead at a travel booking company is reviewing a contractor's Android code for Zoom-based customer support. Many unfamiliar names begin with the same prefix, and he wants to know which ones are the main building blocks of Zoom's kit.

The Zoom plugin in the GitHub repository anthropics/knowledge-work-plugins carries an Android reference map in its contact-center skill. That map lists seven core types of the Zoom Contact Center Android SDK:

- `ZoomCCInterface`
- `ZoomCCItem`
- `ZoomCCContext`
- `ZoomCCService`
- `ZoomCCChatService`
- `ZoomCCVideoService`
- `ZoomCCScheduledCallbackService`

Each starts with `ZoomCC`, but the prefix alone doesn't make a name a core type, because the map puts listeners such as `ZoomCCChatListener` and the enum `ZoomCCIInterfaceType` under other headings. The lead can compare the contractor's code against these seven names and check anything unclear in the map's primary reference, https://marketplacefront.zoom.us/sdk/contact/android/index.html.